**Anthropic Human Review: when does disabling it become available, and is there a catch?**

An Organization Admin gains the ability to turn off Anthropic Human Review after the terms for Enterprise Frontier Safeguards (EFS, in beta) are accepted. The catch depends on platform. On Claude Platform or Claude Models on Google Cloud (Anthropic managed), turning it off for a workspace also turns on Access Transparency there, the record of Anthropic personnel access to covered data, and that can never be undone. On Claude Platform on AWS, the triggers for Access Transparency are turning on EFS for the workspace or attaching a customer-managed key. Using customer-owned storage requires Human Review to be off, which means people at your organization must review Safety Cases.